Seeing who is in a Zoom Phone monitoring group and putting new members into it call for different granular OAuth scopes. Adding members uses `phone:write:monitoring_group_member:admin` or `phone:write:monitoring_group_member:master`, with a singular resource name. Retrieving the members uses a plural name that begins with `list_`, namely `phone:read:list_monitoring_group_members:admin` or `phone:read:list_monitoring_group_members:master`. The Monitoring Groups table in `granular-scopes.md`, the OAuth scopes reference of the Zoom plugin for Claude in anthropics/knowledge-work-plugins, gives both pairings.